**Worked example: from a first request to a drafted grant report**

This example follows the scenario in Claude Academy's tutorial "Claude for nonprofits in action: getting started." It has two parts, separated by weeks.

*Part one: setup*

1. The person in the scenario is a nonprofit operations lead with no prior experience of Claude. She begins by asking Claude to learn where everything is kept in her organization.
2. Claude replies with questions. They come in a few rounds, and the rounds are quick.
3. One of the organization's tools is still out of Claude's reach at this point. The operations lead connects that tool herself. This is the action in the scenario that belongs to the user rather than to Claude.

*Part two: the first payoff*

4. Weeks pass, and a grant report comes due.
5. Claude goes straight to the right tools and drafts the report.

*Reading the example*

The grant report plays no part in the opening request, which is only about where things are kept. The questions in step 2 and the connection in step 3 are done ahead of any specific deliverable. When the report does come due in step 4, the scenario moves directly to the tools and the draft in step 5.